`Anthropic::UserMessageParam`, `Anthropic::AssistantMessageParam`, and `Anthropic::SystemMessageParam` are the three members of the union `Anthropic::MessageParam` in v2 of the Ruby SDK for the Claude API, the release line for API version `2026-10-21`. Each class stands for one message role. `Anthropic::Beta::BetaMessageParam` has the same structure, as a union of its own three classes. None of this affects a message written as a hash:

```ruby
{role: :user, content: "Hello, Claude"}
```